A maker of warehouse barcode software prototyped its Claude agent directly on the Claude API, letting the SDK execute inventory functions automatically. Production is planned for Amazon Bedrock, with a second deployment on Microsoft Foundry next year. The architect needs to know whether the automatic function loop exists there too.

That loop is the SDK tool runner, which runs tools when Claude calls them and manages conversation state. It is offered on these platforms, in beta on each one:

- Claude API
- Amazon Bedrock
- Amazon Bedrock (bedrock-runtime)
- Claude Platform on AWS
- Claude Models on Google Cloud (Anthropic managed)
- Claude Models on Google Cloud (Google managed)
- Microsoft Foundry

Both planned targets appear on the list, so the design can keep the tool runner in each deployment. The architect should record that its status is beta on all seven, including the Claude API where the prototype started.